The computed-figures rule of Anthropic's Claude for Manufacturing plugin, written in `shared/computed-figures.md`, exists to stop one particular failure. A skill does the work correctly and then writes its summary from memory. The file's examples are a summary that says "eleven maintenance records" where the data holds six, "3.1× the control limit" where the division gives 2.36, and "five orders" where the file has six, with the customer's own order being the one missed. Each wrong figure is stated with total confidence.